An IT administrator at a design agency has named the company's startup program in Claude Code's managed settings on every Mac, yet coding sessions in the desktop app never run it.

Claude Desktop on 3P has its own switch for a corporate launcher, the program an organization uses to start Claude Code. He needs to set `claudeCodeProcessWrapperEnabled` to `true` in Claude Desktop's configuration. While that key is absent, Claude Desktop starts Claude Code directly.

If the device's managed profile sets `bootstrapUrl`, his bootstrap server has to return `claudeCodeProcessWrapperEnabled` as well, since a bootstrap response that omits the key switches the launcher off. The switch doesn't change the Windows exceptions: sessions on a Windows device itself, in WSL, or on a Windows SSH host start without a launcher.